Searching container logs for "success", "ok" and "done" gave a radio station's developer nothing useful after a producer asked Claude to look up a track in the internal music library.

The phrase to search for is `request completed`. The station reaches its MCP server through an MCP tunnel in Claude Enterprise, and the service that writes this message is `mcp-proxy`, the proxy in the tunnel stack. On a Docker Compose install, run this within 2 minutes of the test tool call:

```bash
docker compose logs --since 2m mcp-proxy | grep "request completed"
```

The `--since 2m` option limits the output to the last 2 minutes, so an older call drops out of view. If the producer's request was longer ago than that, have her ask Claude to use the tool again and then run the command promptly.